**`error` and `error_description` in Claude Platform OAuth: two delivery channels**

`error` and `error_description` carry protocol failures in Claude Platform OAuth, a Beta Service whose behavior can change. On the browser redirect, `auth.claude.com` adds them to your app's redirect URI as query parameters, together with `state` and `iss`. At the pushed authorization request (PAR), token, and revocation endpoints, the same two names normally arrive as fields of a JSON response body. For most refusals, the revocation endpoint pairs that body with HTTP 400. Some back-end failures use another format, so the JSON fields aren't guaranteed.